Kwame writes onboarding notes for contractors who need his team's Claude Code plugin, and people keep skipping the step that adds the plugin catalog, then wondering why the install fails. He wants a single line.

The `--marketplace` option adds the marketplace and installs the plugin together. Inside a Claude Code session, on v2.1.275 or later:

```text
/plugin install deploy-helper --marketplace your-org/your-marketplace
```

From the shell, on Claude Code v2.1.292 or later:

```bash
claude plugin install deploy-helper --marketplace your-org/your-marketplace
```

The two forms have different minimum versions, so Kwame should note both. Contractors on older releases still use two steps: `claude plugin marketplace add your-org/your-marketplace`, then `claude plugin install deploy-helper@your-marketplace`.